# Code review: a Python report of plugin marketplace defaults

The script below calls List Plugin Marketplaces in the Claude API over HTTP with Python's `requests` library. The endpoint belongs to the Plugins API, which is for Claude Enterprise organizations only (not Claude Platform, or Claude Console, organizations, and not those with HIPAA readiness enabled).

```python
URL = "https://api.anthropic.com/v1/organizations/plugin_marketplaces"
LABELS = {"required": "Required", "auto_install": "Auto-install",
          "available": "Available", "not_available": "Not available"}

body = requests.get(URL, headers={"Authorization": f"Bearer {key}"}).json()
for m in body["data"]:
    print(m["name"], LABELS[m["default_installation_preference"]])
```

**No version or beta header.** Omitting `anthropic-beta: ce-plugins-2026-09-01` is allowed, but the request must then send `anthropic-version`.

**Only the first page is read.** The default `limit` is 20, within an allowed range of 1 to 1000. Further results need the `next_page` token passed back as `page`.

**The lookup fails on null.** `default_installation_preference` is the organization-wide setting given to each Plugin in an organization marketplace that has no setting of its own. Members' personal marketplaces return null for it.

**The lookup fails on new values.** A value that the API does not yet name is returned as stored. The same holds for `source` and `sync_status`.

```python
headers = {"Authorization": f"Bearer {key}", "anthropic-version": "2026-10-21"}
params = {"limit": 1000}
while True:
    body = requests.get(URL, headers=headers, params=params).json()
    for m in body["data"]:
        pref = m["default_installation_preference"]
        print(m["name"], "n/a" if pref is None else LABELS.get(pref, pref))
    if body["next_page"] is None:
        break
    params["page"] = body["next_page"]
```

The revision sends the header, follows the token until it is null, and prints unrecognized values unchanged.